The `session.error` that precedes a `retries_exhausted` idle is where a Claude Managed Agents (beta) client finds out what went wrong. `retries_exhausted` is the stop reason for an agent turn that failed on an error. When the session remains idle afterward, read that earlier error event and fix its cause. Two paths are then open. Send a `user.message`, or read the `result` of each workflow run yourself, a workflow run being one execution of a multi-agent program that the agent wrote.